Shoppers ask an appliance retailer's help assistant one thing at a time, such as which filter fits a given dishwasher. A product manager who wants fewer wrong answers has heard that a second reviewing agent improves quality and proposes one for each reply.

That advice, in Claude Managed Agents (beta), is about the many items of a dynamic workflow run, a batch job spread across agents. It leaves the rule for one-at-a-time questions unchanged: the agent works out each answer itself, with no extra checker agents and no second model pass, since each pass multiplies the cost of every answer.

For accuracy, the developer gives the agent the manuals and tools it needs, tells it in the `system` prompt to check its work before replying, and raises its effort above the model's default. A code check that calls no model is fine. If the manager explicitly asks for a checker anyway, it gets built.